Some organizations must do their own output validation when calling Claude Fable 5.2 or Claude Mythos 5.2, because structured outputs aren't available to them. For these organizations, `output_config.format` (JSON outputs) and `strict: true` (strict tool use) need to be stripped from requests, with application code taking over the check. The same was already true for Claude Fable 5.1. The condition that triggers this restriction is the organization's use of customer-managed encryption keys (CMEK).